**Q: I assumed extended thinking always hands back every step Claude reasoned through, in readable text. Was that how the Claude 4 models shipped?**

No. When Claude Opus 4 and Claude Sonnet 4 launched on May 22, 2025, the default behavior of extended thinking in Claude 4 models was to return a summary of Claude's full thinking process.

The full thinking was still part of the response, though not in readable form. It was encrypted and returned in the `signature` field of the `thinking` block output. An application that displayed thinking from Claude Opus 4 or Claude Sonnet 4 under that default was therefore showing the summary, while the complete thinking sat encrypted in `signature`.